An agent reviewing code on a self-hosted Claude Managed Agents server may be looking at an older state of the repository than the one on your Git host. The reason is that the server leaves a session's clone as it is and doesn't refresh it. To bring in commits that arrived later, instruct the agent directly, for example with "Fetch the newest commits before you continue the review."